Parallel tool use and programmatic tool calling are two Claude Platform features for work that involves many tool calls. Parallel tool use means that Claude can call several tools in a single response. Programmatic tool calling moves the calls into code: Claude calls your tools from code in the code execution container, which replaces one model round trip for each call.